The Claude Plugins API uploads new versions of organization-owned plugins in a `manual` marketplace; if such a plugin is not pinned to a chosen version, members can lose it after the upload because of content scanning. The API cannot upload to a member-owned plugin in a `manual` marketplace, whose owner stores new versions in claude.ai. For a marketplace synchronized from Git, change the files in the repository and the next synchronization stores the version. Someone who manages the marketplace can start one in claude.ai, but the API cannot.